`workspace:manage_tunnels` and `org:admin` are examples of `oauth_scope` values that put a Workload Identity Federation (WIF) rule outside what OAuth-authenticated callers of the Claude Admin API may create or modify. Those callers handle only rules scoped `workspace:developer` or `workspace:inference`, and a rule with any other scope is created and edited in the Claude Console. The `org:admin` scope has one more condition: the service account that the rule targets must have `organization_role` set to `admin`.